Gustavo is an Admin in his firm's Claude Enterprise organization. His manager asked for an analysis of how the finance team uses Claude and what it costs, but the feature that produces it hasn't been switched on, and he isn't sure whether he can do that himself.

The feature is smart reports, and he can't: only a Primary Owner or Owner can enable it for the organization. Using it is open to more roles. Once it is on, a Primary Owner, Owner, Admin, or a custom role with Analytics view access can create and view reports. Gustavo asks an Owner to enable it and then builds the finance report with his Admin role.

Smart reports are unavailable to Enterprise organizations that use customer-managed encryption keys (CMEK), a HIPAA configuration, or a hybrid deployment running inference on their own cloud provider.